**Q: I assumed the Public Holdings connector for Claude had no event-related tools. True?**

No, it has five of them. Public Holdings, the Claude marketplace connector that brings a Public investment portfolio into Claude, lists these event tools:

- `get_current_event`
- `get_event_categories`
- `get_event_contract_bars`
- `get_event_details`
- `get_event_summary`

Four share the prefix `get_event_`. The fifth, `get_current_event`, breaks that pattern, so anyone scanning the alphabetical tool list for names beginning with `get_event_` would count only four. Together these five make up part of the 24 tools that Public Holdings lists.